While preparing a workshop for adult learners, a programming instructor named Adaeze plans to show a sample add-on from the Claude Agent SDK for Python. She wants to tell her class beforehand what the reply should contain.

The add-on is the demo plugin in the `anthropics/claude-agent-sdk-python` repository, and its Greet Command is a written instruction to Claude:

```markdown
When the user runs this command, greet them warmly and explain that this message came from a custom plugin loaded via the Python SDK. Tell them that plugins can be used to extend Claude Code with custom commands, agents, skills, and hooks.
```

Adaeze can therefore list three requested parts for her students: a warm greeting, an explanation that the message came from a custom plugin loaded via the Python SDK, and a description of what plugins can be used for. The instruction applies when the user runs the command.